A developer of a real estate listing analyzer wrote a cleanup loop that archives every worker that looks inactive. Since the agent began handling large batches, the loop has been logging 400 errors.

Those workers are threads of a workflow run in Claude Managed Agents dynamic workflows (beta, header `managed-agents-2026-04-01`), where each thread is one agent's event stream. While a run is open, a client can't archive its threads. The attempt returns a 400 with `error.details.error_code: "workflow_run_open"`, unless the server has already archived that thread.

The cleanup is also unnecessary, because the server archives each of a run's threads no later than the run's end. The loop should skip any thread whose `workflow_run_id` is set. That field holds the run's ID on a run's threads and is `null` on all others.